Writers on a crime fiction workshop site get live feedback on their chapters from `claude-opus-5-5`. When a safety classifier declines a scene, the site shows a "try again" button that sends the text to a second model. The developer would prefer one call and one answer.

Server-side fallback does that. With the beta `server-side-fallback-2026-07-01` and the `fallbacks` request field, the API retries the refused request on another model and returns a single response. The field takes `"default"` or a list of up to three entries naming permitted fallback models. It is in beta on the Claude API and on Claude Models on Google Cloud (Anthropic managed).

It has limits. Batch requests and Microsoft Foundry don't support it. Only a safety classifier's refusal starts a fallback, not a rate limit or overload error, and some refusal categories are never retried.